# Test plan: cache regression cases for a Claude agent that thinks and calls tools

This plan covers an agent on the Claude Messages API that uses thinking, tool use and prompt caching, and that passes thinking blocks (the model's reasoning content) back in later requests. Each case records `cache_read_input_tokens` and `cache_creation_input_tokens` from `usage`.

**Case A: tool-result turns only.**
Setup: run several turns in which every user message holds nothing except tool results.
Expected: the cache remains valid across the loop.

**Case B: text reply on a model that keeps thinking.**
Setup: after Case A, add a user text block, which is non-tool-result content. Run it on Claude Sonnet 4.6.
Expected: the cache stays valid and earlier thinking remains in context. The same default applies to later Sonnet models, Claude Opus 4.5 and later Opus models, Claude Haiku 5.5, and all Claude Fable and Claude Mythos models.

**Case C: text reply on any other model.**
Setup: repeat Case B on Claude Haiku 4.5, which is outside that group.
Expected: the cache is invalidated and all previous thinking blocks are stripped from context. The test treats this as specified behavior and not as a defect in the agent.

**Case D: guard against edited history.**
Setup: before each call, compare the tools, the system prompt and all earlier messages with what was previously sent.
Expected: no differences. On models with preserved thinking, an edit to any of the three risks more than a cache miss, since a request returning thinking blocks can get a 400 error. The case asserts on the agent's outgoing request, because the error is possible and not guaranteed.